New hires at a hotel group ask an onboarding assistant the same things week after week: linen procedures, late checkout rules, banquet setup. Each time, the agent works through the full stack of operations handbooks, and the developer pays for that reading again.

The knowledge wiki quickstart for Claude Managed Agents (beta) targets this pattern of repeated questions over one body of documents. It is at `managed-agents/knowledge-wiki` in the `anthropics/claude-quickstarts` repository on GitHub.

The approach has two stages. First, the document corpus, here the handbooks, is distilled once into a knowledge wiki. After that, questions are answered from the wiki at a fraction of the cost. The saving comes from repetition, since the distillation happens a single time and many later questions draw on its result. The developer can use the quickstart as the model for the onboarding assistant.